# The two checkpoints of the Claude plugin directory

A plugin reaches the Claude plugin directory only after the developer portal has examined its files, which happens at two separate points. The first is *validation*. It runs on demand, when someone selects the **Validate** button in the plugin submission form at claude.ai/directory/manage. The second is the *scan*, which begins only after the plugin has been submitted.

The scan recurs. The directory follows a branch or tag, and each new commit that it picks up from there is scanned. A scan does two jobs: it checks the plugin's files again, and it runs a security scan. The two checkpoints also report in different places. Validation produces its report inside the submission form, whereas scan results are shown on the plugin's page in the developer portal.

One kind of validation finding links the checkpoints directly. The result called "Refused after you submit" appears in the validation report with the label **Will be refused**. Such a finding does not prevent submission, but it tells the author what the scan will do: the scan refuses that version of the plugin until the problem is fixed or the author wins an appeal.

Both checkpoints are automated checks, and Anthropic's pre-submission checklist for plugins describes those automated checks only. A further requirement sits alongside them. Every plugin listed in the directory also has to follow the Anthropic Software Directory Policy.